**`MFG_*` variables and the `## Plant rates` file in Claude for Manufacturing**

An `MFG_*` environment variable and a confirmed entry in the `## Plant rates` file at `rates_path` are the two routes by which a commercial rate, such as labor or burden rate, reaches the Claude for Manufacturing plugin. The variable wins when it is set. The plugin's `onboarding` skill tells Claude to check each variable by name first, without printing it. A rate found there is marked "set in environment" and is not asked for, while every other rate is asked for once.